**Q: What happens if someone says something worrying to Wonda, Wondr Health's AI coach? How does a person find out?**

A parallel safety subagent watches every turn of the conversation. Each time, it checks the participant's input and the conversation history for three things: clinical risk, off-topic behavior and escalation triggers. Claude Sonnet, running through Amazon Bedrock, detects the escalation scenarios. When the subagent fires, it automatically creates a Zendesk ticket that records the risk level and a full summary of the conversation. Follow-up by one of Wondr Health's human coaches is gated on severity, so the seriousness of the flag governs the handoff.